**Q: What happens, step by step, when the sourcing skill in the claude-for-manufacturing plugin receives a supplier-caused flag?**

The skill, `supplier-quote-request`, carries out the closing step of Chain 5, the chain that runs from a supplier-caused escape to an alternate source. The contract gives four actions in order:

1. It checks the gate. Without an `approved` state, there is no outbound package.
2. It verifies the revision against the ERP item master, and a mismatch is a hard stop.
3. It flags single-source risk, which applies when the part's only qualified supplier is the one implicated.
4. It notes requalification lead time, since an alternate cannot just start shipping.